**Q: Reset App Data in Claude Desktop only clears things on my computer, doesn't it? Also, I can't find "Delete Cowork VM Sessions and Restart" anymore.**

**A:** It can reach beyond your computer. Claude Desktop v4.16336.0 (2026-11-03) changed Reset App Data to also delete the signed-in account's Cowork tasks from Anthropic servers before it resets. This happens where the confirmation dialog says so, so read that dialog before you confirm if you want to keep your Cowork tasks.

The menu item that you're missing was renamed in the same release. Under Help > Troubleshooting, Delete Cowork VM Sessions and Restart became Delete Cowork Data and Restart.